A wedding-planning app is getting an assistant that builds seating charts, and its developer is stuck on ordering: post the couple's request first, or start listening for replies first?

With Claude Managed Agents (beta), listening comes first. A session is a running agent instance, and events are the messages exchanged between it and your application. In the quickstart pattern for the Python SDK, you open the session's event stream, send the user message from inside that `with` block, and then loop over the stream. Here `client` is an `Anthropic()` client and `session` already exists:

```python
with client.beta.sessions.events.stream(session.id) as stream:
    client.beta.sessions.events.send(
        session.id,
        events=[
            {
                "type": "user.message",
                "content": [
                    {"type": "text", "text": "Write a script that seats 80 guests at 10 tables"},
                ],
            },
        ],
    )

    for event in stream:
        if event.type == "session.status_idle":
            break
        print(event.type)
```

The `send` call is indented under `with`, so the stream is already open when the request goes out.